Choosing default models and settings that keep cost in check is one of the skills Anthropic and AWS intend to teach for Claude Code, Claude Enterprise and Claude Desktop on Amazon Bedrock, along with setting up admin and spend controls for those products. These topics are presented as a before-and-after cost comparison, the first of the two planned for the October 21, 2026 webinar "Tokenomics on AWS."